**Keeping logs and search results out of a Claude Code conversation**

Suppose a side task in Claude Code means reading long test logs or opening many files, and you only need the conclusion. Doing that work in the main conversation would fill it with text that you will never look at again. The Claude Code feature for this situation is the subagent: a specialized AI assistant that handles one type of task, works in its own context, and hands back nothing more than the summary.